**An upgrade audit at a dental-supply distributor**

During quarterly maintenance, a developer at a dental-supply distributor searches the codebase for version strings. Two turn up: `computer_20251124` in the bot that operates an ordering screen, and `skills-2025-10-02` in the service that manages the company's packaged instructions for Claude.

Each string has a documented migration on Claude Platform, and they are separate jobs:

- **Computer Use:** the migration goes from `computer_20251124` to `computer_toolset_20260801`. The Computer Use documentation holds the steps, the toolset's setup and a part on API support.
- **Skills API:** the migration starts from `skills-2025-10-02`. The steps are in the Skills Guide, together with usage of `/v1/skills`.

The developer should open one ticket per migration and follow the published steps on platform.claude.com for each, instead of guessing at replacements.